Getting a row for every period in which a member resolves a spend limit means leaving the period filter out altogether. Passing an empty list does not do the same job: it matches nothing. To narrow the report to particular limit periods, list them. In the Anthropic Terraform provider, which is in public beta, this filter is the optional `period` argument of the `anthropic_beta_effective_spend_limits` data source.

```hcl
# One row per period each member resolves a limit for
data "anthropic_beta_effective_spend_limits" "every_period" {}

# Matches nothing
data "anthropic_beta_effective_spend_limits" "no_period" {
  period = []
}
```